An architecture studio's project assistant has tools with very different outputs: a site temperature, a floor-plan picture, a specification file and hits from a materials index. The developer flattens everything into text, assuming that a tool can return nothing else.

In the Claude API, output goes in the `content` field of a `tool_result` block, and that field accepts two forms. A plain string such as `"15 degrees"` fits the temperature. A list of content blocks fits the rest, and the allowed types are `text`, `image`, `document` and `search_result`.

The choice narrows if the studio later adds the computer use or browser use toolset. Results for their member tools, such as `screenshot` or `navigate`, may contain only `text` and `image` blocks, with a browser use result allowed one additional `browser_state` block.